The legal-builder-hub installer, in Anthropic's claude-for-legal repository, rejects certain content in any of a skill's freshness fields (`last_verified`, `freshness_window`, `freshness_category`, `verified_against`) at install. The rejected kinds are free-form prose, multi-line strings, directives, role-change language, unusual unicode and encoded content. The installer records the raw value in the install log, truncated, quoted and never interpreted, and then treats the field as missing.